Efficient mode, which limits members to Sonnet and Haiku models in the new unified Claude experience on Enterprise plans, is turned on by Owners. There are two places to do it. The Models page turns it on for the whole organization, and the Models tab of a custom role turns it on for that specific role. With it on, new sessions begin on Claude Sonnet 5.5 at low effort.